A tool-calling agent on the Claude API finishes each turn in about 30 seconds and starts the next right away. Its shared prefix is read again and again, and every read renews the cache entry, so an hour-long lifetime would bring a doubled write price and nothing else. Steady, continuous traffic is in the same position. For both, the strictly cheaper choice in prompt caching is the default 5-minute TTL (time-to-live):

```json
"cache_control": {"type": "ephemeral"}
```